A week-over-week comparison needs an earlier day to compare against. Where neither the stored history nor the plant's exports hold such a day, the morning production report leaves its week-over-week movers out altogether. This is the instruction given to Claude in `daily-production-report`, a skill in the Claude for Manufacturing plugin published by Anthropic.